**Prompts that reappeared after an update**

Elena administers Claude Code for an organization that has the HIPAA configuration applied. After developers updated from v2.1.283 to v2.1.290, they reported that new terminal sessions were asking before most edits and shell commands again.

The built-in starting permission mode explains it. When an organization has the HIPAA configuration applied and the session is eligible for it, that mode is `default`, also called Manual mode, on v2.1.285 through v2.1.325. Other versions follow the normal default for terminal and VS Code extension sessions: `auto`, where a classifier model reviews actions, with v2.1.283 or later. Earlier versions start in `auto` only on Pro, Max, Ultra or Team plans in sessions that fetch feature flags, and in `default` otherwise.

In a terminal, this built-in default applies only when neither a flag such as `--permission-mode` nor `permissions.defaultMode` selects a mode.